Wei builds agents for several clients of a marketing agency and likes readable names, so he plans to label projects `acme:spring-campaign` and to compose conversation IDs in the same style before saving chats to Redis.

That plan is unsafe with the Redis reference adapter for `SessionStore` in the Claude Agent SDK for Python. The adapter uses `:` as its key separator, as in the key for the main transcript list:

```
{prefix}:{project_key}:{session_id}
```

If `project_key` or `session_id` is derived outside the SDK and can contain `:`, keys may collide, and collisions would mix data across keys. Wei has to ensure that his own values can never include a colon. The alternative is to rely on the SDK's values: `project_key_for_directory()` and the SDK's UUID session IDs are already safe.